**Who decides that a message is hard?**

A language-learning app wants Claude, called through the Claude API, to breeze through vocabulary drills and think longer about essay feedback within a single session. The developer is stuck on how the code would know which is which.

Varying effort (thinking and tool-call depth) between user turns is done with per-message effort, which keeps the cached prefix where it is accepted. Something on the application's side has to pick out the hard turns, and there are two candidates. One is the task type, where the application knows it; this app does, since drills and essay reviews come from different screens. The other is a classifier, useful for free-form messages. A classifier's own cost counts against the saving, and so do its mistakes.

Either way, this exchanges capability for cost, so it should be validated on the app's eval like any other tradeoff.